After an acquisition, a survey-analysis product has to take its parent company's name, web address, and sign-in return addresses. The engineer assigned to it hesitates over the save button, unsure whether one click commits everything.

On a live Linked billing app (Claude Platform OAuth, beta), it doesn't. She edits the name and homepage on the **Appearance** tab of the Claude Console and the redirect URIs on the **Settings** tab. Clicking **Save changes** opens a dialog box before anything is saved. If it displays **Prove your domain**, she proves each named domain one at a time: add its DNS TXT record, click **Check**, and once it reads **Proven**, click **Next domain** or **Continue**. **Save and send** then saves the change and sends it to review, and new connections are limited to test users until Anthropic approves. With invoiced billing, no change starts a review.